**Is writing the request, tool call, tool result cycle by hand the only option on Claude Platform?**

No, the tool runner runs the same loop for you. A hand-written Claude API tool loop sends a request, executes the tool calls in the response, returns the results, and repeats until Claude stops asking for tools. The tool runner is the alternative to coding that cycle yourself.

If you do write your own for an agent with thinking, it needs to read blocks by type, send each response back whole and only add to the history. Before production it also needs handling for stop reasons such as `max_tokens` and a limit on requests per turn.